**Global, multi-region and regional routing compared**

Global, multi-region and regional endpoints on Claude Models on Google Cloud (Google managed) are distinguished by the set of places a request may be sent. The global endpoint can send it to any region that has available capacity. A multi-region endpoint narrows the set to regions within one geography: the United States for `"us"`, the European Union for `"eu"`. A regional endpoint narrows it to the single region named, such as `"us-east5"` or `"europe-west1"`, and sends requests nowhere else.